**Server rejected my `tools/call` over missing `Mcp-Param` headers. Fail the call?**

Refresh and retry instead. `Mcp-Param-*` headers mirror tool parameters that an MCP server has marked with `x-mcp-header` in the tool's `inputSchema`. SEP-2243, the Model Context Protocol proposal for the Streamable HTTP transport (created 2026-02-04, Final), covers rejections where required `Mcp-Param-*` headers are absent or disagree with the request body. The client SHOULD call `tools/list` to get the current `inputSchema`, then resend the original request with the appropriate headers.

In the SEP, a server signals a header validation failure with HTTP `400 Bad Request` and JSON-RPC error `-32001` (`HeaderMismatch`). Because the SEP is preserved as a historical record, confirm these details in the current MCP specification.